Some rows in a fabric shop's import tool show a name with no value, and others a value with no name. The tool asks `claude-opus-5-6` for "field: value" lines from mill sheets, with citations enabled in the Claude API, and treats every returned block as one row.

Text blocks and lines are different units. A cited block can hold only a value or a whole line, so the parser must rebuild lines itself. It reads the `text` blocks in order, appends to the current line, starts a new line at each newline character, and gives a block's `citations` to every line containing part of its text. In Python, with `content` as the response's JSON block list:

```python
lines = [{"text": "", "citations": []}]
for block in content:
    if block["type"] != "text":
        continue
    for i, part in enumerate(block["text"].split("\n")):
        if i > 0:
            lines.append({"text": "", "citations": []})
        lines[-1]["text"] += part
        if part:
            lines[-1]["citations"].extend(block.get("citations") or [])
```

Each entry in `lines` is then ready to split into a name and a value.